**Q: My Anthropic org is on zero data retention. Am I right that the CopilotKit finance assistant quickstart won't run for us as shipped?**

Yes, you have that right. The copilot-kit-ag-ui quickstart in anthropics/claude-quickstarts runs its `financial-assistant` agent on `claude-fable-5`, and that model requires 30-day data retention on the org. It is not available under zero data retention.

Retention is one of the account requirements. The account must also have the Managed Agents beta, since the demo's agent is a Claude Managed Agent, meaning Anthropic hosts its loop and container. For credentials you can choose between two options: set `ANTHROPIC_API_KEY`, or have a profile created with `ant auth login`, the login command of the `ant` CLI. Either one satisfies the credentials check.